Product descriptions on a handmade-ceramics marketplace suddenly read like telegrams: "Blue glaze. Holds tea. Fired twice." The generator's prompt still contains a rule from an earlier model's era, "never exceed ten words per sentence," and the only recent change was moving to Claude Fable 5.2.

The rule is the cause to look at first. Claude Fable 5.2 adheres closely to style instructions, so a strict ceiling on sentence length can produce choppy prose. No code has to change for this behavior to appear; the old prompt is enough. The developer should review prompts and harnesses designed for earlier models, find hard caps like this one, and remove or loosen them where flowing text is the goal. Any style rule left in a Claude Fable 5.2 prompt should be one the developer really wants followed closely.